# Code review: a Claude Managed Agents webhook endpoint (Python, FastAPI)

The submitted draft has several defects:

```python
# DRAFT, do not ship
@app.post("/webhooks/anthropic")
async def receive(req: Request):
    event = json.loads(await req.body())
    finalize_run(event["resource_id"])
```

**1. Nothing is verified.** The Claude Cookbook's reference handler (April 8, 2026) computes an HMAC-SHA256 hex digest over the raw body, checks it against the `x-anthropic-signature` header with `hmac.compare_digest`, and answers 401 when they differ.

**2. The secret needs a home.** Its key is the `whsec_...` value issued when the webhook is registered in the Console (Settings → Webhooks). That value is visible only once, so load it from a secrets manager.

**3. Idle is treated as finished.** `session.status_idled` also fires while the agent waits for a tool result. Check for an unanswered `agent.custom_tool_use` first.

**4. Budgets are ignored.** For sessions with a budget, `session.budget_reached` fires once when list cost hits the cap. The session is paused with its work preserved, and someone must choose between raising the cap and leaving it paused.

Revised, with `client` as an `Anthropic()` instance and `has_result`, `enqueue_for_review`, `finalize_run` and `review_budget` written by us:

```python
def verify(body: bytes, sig: str) -> bool:
    expected = hmac.new(WEBHOOK_SECRET.encode(), body, hashlib.sha256).hexdigest()
    return hmac.compare_digest(expected, sig)

@app.post("/webhooks/anthropic")
async def receive(req: Request, x_anthropic_signature: str = Header()):
    body = await req.body()
    if not verify(body, x_anthropic_signature):
        raise HTTPException(401)
    event = json.loads(body)
    session_id = event["resource_id"]
    if event["event_type"] == "session.status_idled":
        events = client.beta.sessions.events.list(session_id=session_id)
        pending = [e for e in events.data
                   if e.type == "agent.custom_tool_use" and e.name == "escalate"
                   and not has_result(events, e.id)]
        if pending:
            for tu in pending:
                enqueue_for_review(session_id, tu.id, tu.input)
        else:
            finalize_run(session_id)
    elif event["event_type"] == "session.budget_reached":
        review_budget(session_id)
    return {"ok": True}
```